**"Allow for all tasks" is grayed out in Cowork's approval dialog. Our org's tool policy permits the tool, and I saved always-allow for it earlier. What gives?**

Those symptoms match the organization setting **Allow "Always allow" for connector tools** being off, which is its default on Team and Enterprise plans. While it's off, Claude Cowork grays out "Allow for all tasks" even if your organization-wide tool policies allow the tool in question. Always-allow preferences that you saved earlier for write tools aren't honored either. You'll approve these tools task by task until the setting is turned on in Organization settings > Cowork, under **Permissions**.